The worker in a self-hosted Claude Managed Agents sandbox is the process you run to execute the agent's tools on your infrastructure (`config.type: "self_hosted"`). It gets its work by long-polling Anthropic's work queue. All connectivity is outbound-only, meaning the worker reaches out to Anthropic and Anthropic never dials into the network that hosts the sandbox. `EnvironmentWorker.run()` in the SDK and `ant beta:worker poll` in the CLI are the two ways to run such a worker.